Arjun's startup has a recipe-planning app whose backend calls Claude Opus 4.7, and he wants to move it to the next model. He had begun pasting fragments of notes into Claude Code so that it would know what to adjust.

The `/claude-api` skill in Claude Code is the place to turn for this. Version 2.1.154, released May 28, 2026, added two things to that skill: support for Claude Opus 4.8, and guidance for migrating from 4.7 to 4.8. Arjun's upgrade matched that exact pair of versions.

He first ran `claude --version` to confirm that his installation included the release. Then, inside a session opened on his backend project, he invoked the skill and asked for help moving his code from Opus 4.7 to Opus 4.8:

```
/claude-api
```